**Briefing: what the Bubble Letter Generator plugin contains**

*Subject.* Bubble Letter Generator is a Claude marketplace plugin that converts a name, a list of names, a few words or the alphabet into bubble letters.

*Contents.* Under the heading "What's included", the plugin's marketplace listing names two items:

1. **Pagespool for FontForge**, which connects to `api.pagespool.com`.
2. **bubble-letter-generator**, a component whose name matches the plugin's, written in lowercase with hyphens.

*When the second item applies.* The listing describes bubble-letter-generator by the situations it is meant for. It is to be used when someone wants text in any of four lettering styles:

- bubble letters
- balloon letters
- puffy letters
- graffiti letters

The text in question can be any of the inputs that the plugin as a whole accepts, from one name up to the entire alphabet.

*Purposes named.* The description of bubble-letter-generator also gives examples of what the lettering may be for. It mentions a door sign, name tags, coat hooks and place cards. These four are examples and the list is not closed, since the description as displayed on the listing trails off with an ellipsis after "place cards".

*Point to note.* Of the two included items, Pagespool for FontForge is the one that the listing shows with a connection address, `api.pagespool.com`.